**Q: Yesterday I dropped Claude Code to low effort for some quick chores. Today I opened a new session to compare levels, and it still seems to be on low. I thought every session started clean?**

It doesn't for this setting. If you set the effort level with `/effort`, the levels low through xhigh persist into your next Claude Code session. Max is handled differently: it is session-only unless set through the `CLAUDE_CODE_EFFORT_LEVEL` environment variable.

For a comparison, make every run declare its own level instead of inheriting one. Pass the flag at launch, which applies to that session only:

```bash
claude --effort low
```

For the run at the model's default, start `claude` and enter `/effort auto`, which resets effort to that default.